The handling pattern for Claude Managed Agents webhooks has three steps: switch on `data.type`, fetch the resource using the ID field named for it (such as `data.session_id`), and return any 2xx status to acknowledge. This Flask route uses the Anthropic Python SDK, verifying the signature on the raw body first; `notify_user` is application code, and deduplication of retries is omitted.

```python
@app.route("/webhook", methods=["POST"])
def webhook():
    try:
        event = client.beta.webhooks.unwrap(
            request.get_data(as_text=True),
            headers=dict(request.headers),
        )
    except Exception:
        return "invalid signature", 400

    data = event.data
    match data.type:
        case "session.status_idled":
            session = client.beta.sessions.retrieve(data.session_id)
            notify_user(session)

    return "", 204
```